**Q: If I update the commercial-legal plugin, my team's setup sticks around, right? I'd hate to redo the interview.**

Yes, it persists. The Commercial Counsel plugin in Anthropic's claude-for-legal repository stores your team's configuration, which it calls the practice profile, at this path:

```
~/.claude/plugins/config/claude-for-legal/commercial-legal/CLAUDE.md
```

According to the plugin's README, that file survives plugin updates. The profile is written by the cold-start interview on first use, and it is a plain-English document about your team that you can edit directly. The plugin's other skills read it before doing anything.